**Walkthrough: one truncated chat, streamed under both mismatch behaviors**

A writing assistant on Claude Sonnet 5.5 trims an early message from its history and then replays a later `thinking` block at `messages.7.content.0`. Sonnet 5.5 has preserved thinking, so the block's `signature` no longer matches the conversation in front of it. The developer streams the Messages API request twice with the beta header `thinking-binding-controls-2026-08-01`.

**Run A**

```json
"thinking": {"type": "adaptive", "block_binding": {"prefix_mismatch_behavior": "drop_block"}}
```

The request succeeds without the stale block. The report is at the front of the stream, in `input_transformations` on the `message` object of `message_start`:

```json
[{"type": "thinking_dropped", "path": "messages.7.content.0", "reason": "prefix_binding_mismatch"}]
```

The path counts positions in the trimmed array that was sent, not in the app's full stored history. The developer's first handler looked only at the final `message_delta` and found nothing, because that event carries the array again only when the server fell back to another model mid-stream. An unedited history would have produced `[]`.

**Run B**

```json
"thinking": {"type": "adaptive", "block_binding": {"prefix_mismatch_behavior": "error"}}
```

No output is streamed; the API answers with a 400. The message begins with the failing block's path, `messages.7.content.0`, calls its `signature` invalid, and gives the cause: "The block is bound to a different conversation." It then proposes removing the block or setting `thinking.block_binding.prefix_mismatch_behavior` to "drop_block", which is the configuration of Run A. Sending Run B's body a second time returns the same error.